A design system set up in Claude lets Claude Slides build a deck in your brand's fonts and colors. Claude picks one in a set order. Your own default design system comes first, if you've set one. Otherwise Claude uses your organization's, unless you've turned that off for yourself. If there's no default at all, Claude asks which design system to use.